A ski resort bought a Priority Tier commitment for its booking assistant, and the developer wants proof that weekend traffic really ran under it. The cost report is no help, since token cost for covered requests is zero there.

The proof is on the usage endpoint of the beta Usage and Cost Analytics API, `GET /v1/organizations/analytics/usage`. Requests served under the commitment appear there with `service_tier: "priority"`. In the Python SDK, which sends the beta header itself, group by that dimension:

```python
client = anthropic.Anthropic()

rows = client.beta.organization.analytics.usage.list(
    starting_at="2026-09-05T00:00:00Z",
    ending_at="2026-09-07T00:00:00Z",
    group_by=["service_tier"],
)

for row in rows:
    print(f"{row.group.service_tier}: {row.usage.total_tokens}")
```

The `priority` row holds the covered tokens. On `GET /v1/organizations/analytics/cost`, the same requests add no token cost because the commitment covers them. Requests past the committed capacity are served at the standard tier.